**Delete a Credential on Google Cloud (Anthropic managed)**

On Google Cloud (Anthropic managed), the Claude API's beta Delete a Credential endpoint is called at `claude.googleapis.com`. The URL contains the project and the workspace ID before the vault route, and the bearer token is an access token printed by gcloud:

```bash
curl https://claude.googleapis.com/v1/projects/$ANTHROPIC_GOOGLE_CLOUD_PROJECT/locations/global/workspaces/$ANTHROPIC_GOOGLE_CLOUD_WORKSPACE_ID/invoke/v1/vaults/$VAULT_ID/credentials/$CREDENTIAL_ID \
    -X DELETE \
    -H 'anthropic-version: 2026-10-21' \
    -H 'anthropic-beta: managed-agents-2026-04-01' \
    -H "Authorization: Bearer $(gcloud auth application-default print-access-token)"
```